# Lab exercise: a small Claude command-line script in PHP

**Goal:** build a script with the Anthropic PHP SDK in four stages.

**Stage 1: install.** The SDK speaks HTTP through PSR-18, the PHP standard for HTTP clients, and finds an installed client on its own. Add Guzzle along with the SDK, since it is the recommended client and streams with no further setup.

```bash
composer require "anthropic-ai/sdk" "guzzlehttp/guzzle:^7"
```

**Stage 2: send a message and print the answer.** Write the arguments as named parameters; any parameter with a default value can only be set by name. The call returns a complete message. Its blocks are in `$message->content`, and the reply text belongs to the `\Anthropic\Messages\TextBlock` among them.

```php
use Anthropic\Messages\Model;
use Anthropic\RequestOptions;

$client = new Client();

$message = $client->messages->create(
    maxTokens: 1024,
    messages: [['role' => 'user', 'content' => 'Hello, Claude']],
    model: Model::CLAUDE_OPUS_5_6,
);

$textBlock = array_find($message->content, static fn ($block): bool => $block instanceof \Anthropic\Messages\TextBlock);
echo $textBlock?->text;
```

**Stage 3: allow one call more retries.** Add the `requestOptions:` named argument. The setting applies to this request only.

```php
$result = $client->messages->create(
    maxTokens: 1024,
    messages: [['role' => 'user', 'content' => 'Hello, Claude']],
    model: Model::CLAUDE_OPUS_5_6,
    requestOptions: RequestOptions::with(maxRetries: 5),
);
```

**Stage 4: switch to a stream.** `createStream` returns Server-Sent Events (SSE) rather than a finished message, so the result goes into a loop.

```php
$stream = $client->messages->createStream(
    maxTokens: 1024,
    messages: [['role' => 'user', 'content' => 'Hello, Claude']],
    model: Model::CLAUDE_OPUS_5_6,
);

foreach ($stream as $event) {
    echo $event->type . PHP_EOL;
}
```

**Check:** stage 2 prints Claude's reply, while stage 4 prints the type of each event on its own line.